**Who sees a request made to Claude in a channel thread**

Whatever a person asks Claude in a Slack channel thread can be read by every member of that channel, whether the member is a teammate or an admin. This is how Claude Tag, Claude working inside a team's Slack channels, behaves in the threads where it does its work. Admins have no dedicated page of messages sent to Claude, yet an admin who is in the channel sees the thread like anyone else there.